# Exercises: which role does the caller get?

These exercises use one entry from `auth.issuers`, the list of OpenID Connect issuers that a self-hosted Claude Managed Agents server trusts for single sign-on.

```yaml
auth:
  issuers:
    - name: corp
      issuer_url: https://idp.example.org
      audiences: [agents]
      groups_claim: /org/teams
      roles:
        - group: "eng-*"
          role: developer
        - group: "ops-?"
          role: admin
        - group: support
          role: user
```

**1. Where does the server look for groups, and for the caller's identity?**
A claim name that begins with `/` is a JSON Pointer, so groups come from `teams` nested inside `org`. Without `groups_claim`, the server would read `groups`. Identity comes from `sub`, the default for `subject_claim`, which accepts a JSON Pointer in the same way.

**2. A caller belongs to `eng-search` and `ops-1`.**
Both patterns match, since `*` covers any run of characters and `?` covers one character. The highest matching role wins, so the caller is `admin`.

**3. A caller belongs only to `ops-12`.**
`ops-?` allows a single character after the hyphen, so nothing matches. This entry has no `default_role`, the field that supplies a role when no `roles` entry matches.

**4. Does `support-emea` match `support`?**
No. A group written without wildcards has to match exactly.

**5. Can `roles` be deleted?**
Only if `default_role` is set, because an entry must set `roles`, `default_role`, or both. A default is appropriate only when everyone who can get a token for this audience should have access.

**6. Is `role: owner` valid?**
No. The roles are `admin`, `developer` and `user`.

**7. Which fields are always required?**
`name`, `issuer_url` and `audiences`. The name `corp` appears in log lines and in the recorded creator of each resource.